A verification subagent, an agent that only tests the main agent's work, is implemented in a simple sequence in Anthropic's article "Building multi-agent systems: When and how to use them" (January 23, 2026). The main agent completes a unit of work. Before proceeding, it spawns the verifier and gives it three things: the artifact to verify, clear success criteria, and tools to perform verification. The verifier does not need to understand why the artifact was built as it was, only whether it meets the specified criteria.